**`production-gate.sh`**

`production-gate.sh` is the example release gate script in Anthropic's AI-native SDLC playbook (August 21, 2026), run as a hook before Claude's Bash commands. It reads the command with `jq` and exits 2 if it cannot read it, or if the command contains both "deploy" and "production" in any letter case while `RELEASE_APPROVAL` is empty. Otherwise it exits 0. Exit 2 blocks the action, and the stderr message goes to Claude.

```bash
#!/bin/bash
# Production deploys require a named release authorization
shopt -s nocasematch
if ! cmd=$(jq -er '.tool_input.command'); then
   echo "The release gate couldn't read the command. Is jq installed?" >&2
   exit 2
fi
if [[ "$cmd" == *"deploy"* && "$cmd" == *"production"* ]]; then
   if [ -z "$RELEASE_APPROVAL" ]; then
     echo "Production deploys need a release authorization." >&2
     exit 2 # exit 2 blocks the action; the message goes to Claude
   fi
fi
exit 0
```